**Q: When a new system gets connected in Claude for Manufacturing, I assume only its line in the systems list changes. Correct?**

That line changes, but it is one of three places. Under the config profile contract of the Claude for Manufacturing plugin, a reconfigure (an update to the stored plant profile) for a newly connected system touches the connector lines, the system's own line under `### Systems`, and the source clock table.

The connector lines are in the `## Plant context` block:

```markdown
- **Connectors live:** Microsoft 365, Oracle NetSuite
- **Connectors not live:** Autodesk Fusion
```

The `### Systems` line gives a system's name and state:

```markdown
- **ERP:** Oracle NetSuite - live (supported)
```

Source clocks are read by `root-cause-capa` and `daily-production-report`, which refuse to correlate across sources when they are missing. Configuration unrelated to the new connection is never wiped.